**We dropped the org-wide wildcard from a Claude Tag Bundle's repositories. I expected dozens of names in `repos_removed`, and the event has none. Did the removal fail?**

An empty list is expected here. When a change adds or removes an `owner/*` entry, that GitHub organization's item in `github_access_changes` lists no repositories that gained or lost write access. Look at two other fields in the item: `previous_access_mode` and `access_mode`. The value `all` stands for `owner/*`, so `all` in `previous_access_mode` and a different value in `access_mode` shows that the wildcard went away.

One caution: if the request to the Claude Tag API (beta, Claude Enterprise only) returned `503`, the Activity Feed might not match what was stored. Read the Bundle's repository lists to check.